Two engineers at a language school split a project. Marco will add customer support to the school's website, and Aiko will add it to the Android and iOS apps. They wonder whether they can follow the same pattern.

They get different advice from the Contact Center Integration guide in the Zoom plugin, a partner-built Claude plugin in anthropics/knowledge-work-plugins. For a Zoom Contact Center website embed, the guide says to use campaign/web SDK scripts with readiness gating, so Marco's page holds its SDK use until readiness is reached. For native mobile, it says to use Android/iOS SDK service lifecycle patterns, so Aiko organizes her code around the life of each service in the mobile SDKs. The guide's `contact-center` skill is the primary one for both of them.